A sports-trivia chatbot gets asked about last night's match. Its developer has been scraping score sites every hour and pasting the results into the prompt, and the scraper breaks whenever a site changes its layout.

The Claude API has a web search tool for this. Launched on May 7, 2025, it allows Claude to access up-to-date information from the web, which is what questions about recent matches require.

A related tool does a different job. The web fetch tool, launched in beta on September 10, 2025, retrieves the full content of specified webpages and PDF documents. The trivia bot has no particular page in mind when a fan asks a question, so web search is the closer fit.